# Code review: a hand-written TypeScript browser loop

A teammate submitted an agent built on the beta browser toolset in Anthropic's TypeScript SDK, without the tool runner. `MyBrowser` is their driver (a subclass of `BetaAbstractBrowserToolset20260801`), `backend` wraps their automation library, `urlPolicy` checks navigation URLs, and `client` is the SDK client. The draft handles a turn as follows, and it has problems:

```typescript
const browser = new MyBrowser(backend, { urlPolicy });
const response = await client.beta.messages.create({
  model: "claude-opus-5-6",
  max_tokens: 1024,
  tools: [browser],
  messages
});
for (const block of response.content) {
  if (block.type === "tool_use") results.push(await browser.toolResult(block));
}
```

**Comment 1: serialize the toolset.** Passing the bare instance is the Python form. A manual TypeScript request takes `tools: [browser.toJSON()]`.

**Comment 2: filter by toolset.** Checking the block type alone selects every tool call. Match the toolset name too, with a type guard:

```typescript
const calls = response.content.filter(
  (block): block is Anthropic.Beta.BetaToolUseBlock =>
    block.type === "tool_use" && block.toolset_name === browser.toolsetName
);
```

The block's field is `toolset_name`, while the toolset's property is `toolsetName`.

**Comment 3: stop on failure.** The browser use tool doesn't allow a turn's later calls to run once one has failed, but each still needs an answer:

```typescript
const results: Anthropic.Beta.BetaToolResultBlockParam[] = [];
let failed = false;
for (const call of calls) {
  if (failed) {
    results.push({
      type: "tool_result",
      tool_use_id: call.id,
      toolset_name: call.toolset_name,
      content: "Not executed: an earlier action in this turn failed.",
      is_error: true
    });
    continue;
  }
  const result = await browser.toolResult(call);
  failed = result.is_error === true;
  results.push(result);
}
```

**Comment 4: close the toolset.** Nothing in the draft releases it. Construct `browser`, wrap the loop in `try`, and put `await browser.close()` in the `finally` block so that it runs even when the loop throws.